**URL handling in the browser toolset SDK**

The browser toolset, in beta in Anthropic's Python and TypeScript SDKs, doesn't parse the URLs your driver reports: tab URLs, download URLs, and the URL returned by `navigate`. Its cleanup consists of replacing line breaks and other control characters with spaces, trimming the ends, and cutting each URL at 4,096 characters. Claude otherwise reads them as the driver wrote them, including the contents of a `data:` URL, the path in a `file:` URL, and any username or password.